**I've worked with OpenAI's API, so I expected a "tool" role in MCP sampling messages. Where is it, and is sampling only meant for Claude?**

There is no such role, and sampling isn't tied to one vendor. Model Context Protocol sampling, which lets servers request LLM generations via clients, is designed to work across multiple provider APIs, including Claude, OpenAI and Gemini. It uses just two message roles, "user" and "assistant". The model's tool use requests arrive in `CreateMessageResult` under the "assistant" role. Tool results go back in messages with the "user" role, and those messages cannot contain other kinds of content.

The feature is deprecated as of protocol version `2026-07-28`. New implementations SHOULD NOT adopt it, and existing ones SHOULD migrate to integrating with LLM provider APIs directly.